# Design note: a product-manual assistant on Claude Opus 5.5

**Goal.** Users ask questions about a set of manuals containing prose and screenshots, and the assistant answers through the Claude API using Claude Opus 5.5.

**Input and output types.** The model reads both text and images, so screenshots can be sent along with the prose. It writes text only, so answers describe a screen in words.

**Capacity.** The context window holds 1M tokens, and a synchronous Messages API reply can run to 128K tokens. The manuals total 400,000 words. On the current tokenizer, introduced with Claude Opus 4.7, about 555k words (or 2.5M Unicode characters) fill 1M tokens, which puts the prose near 720K tokens before images are counted. The older rule of roughly 750k words per 1M tokens applies to models before Claude Opus 4.7 and must not be used here.

**Caching.** The manuals repeat across requests, which suits prompt caching: the text is written to a cache and then read at a reduced rate. For Claude Opus 5.5, writing costs $5 per million tokens for 5 minutes or $8 for 1 hour, and reading costs $0.20 per million tokens. At 720K tokens, a 1-hour write is about $5.76 and each read about $0.14. Prompts under 512 tokens cannot be cached on this model.

**Recent material.** Claude Opus 5.5's training data ends in June 2026. Its reliable knowledge cutoff, the point up to which its knowledge is most extensive and dependable, is the same month. Product changes after that date go into the prompt.

**Limits at runtime.** Rather than fixing capacity numbers in source code, the service asks the Models API, which exposes the limits and capabilities of Claude Opus 5.5 to programs.